A payments team keeps its backend in Go, its admin tool in PHP, and two older services in Java and C#. A developer copying credential setup between them keeps writing `mcp_server_url` and wonders what each SDK calls it.

The credential is the `wag` type for workload authorization grants, the beta, by-request Claude Managed Agents feature that lets an agent call an MCP server as itself. Its field names vary by SDK language:

| Field | Java | PHP | C# | Go |
|---|---|---|---|---|
| `mcp_server_url` | `mcpServerUrl` | `mcpServerURL` | `McpServerUrl` | `MCPServerURL` |
| `aud_tenant` | `audTenant` | `audTenant` | `AudTenant` | `AudTenant` |
| `scope` | `scope` | `scope` | `Scope` | `Scope` |

The server URL is the field to watch, since all four languages capitalize it differently. Java and PHP differ only in `Url` versus `URL`.